**Q: Claude for Government Config: what's the order of precedence between tenant, org and groups?**

Each Config setting in Claude for Government resolves through a chain of five levels, from top to bottom:

1. The Anthropic default
2. Your tenant
3. Tenant-wide group settings
4. The organization
5. Organization group settings

A value set at any level becomes the starting point for the levels below it. The groups at levels 3 and 5 are directory groups that your identity provider has pushed over SCIM. Tenant-wide group settings come before the organization, and organization group settings come after it. Whether a lower level's value replaces, tightens or adds to a higher one depends on the setting's kind and on any locks.